An internal audit dashboard at a game studio lists every configuration that Claude uses in Slack. The developer fetches each one, sees a name, a description and some instructions, and assumes that the part showing which code repositories it can reach went missing through a bug.

Nothing is missing. In the Claude Tag API (beta, Claude Enterprise organizations only), that record is the Bundle object, `beta_claude_tag_bundle` on `beta/organization/claude_tag/bundles`. It holds three things about a Bundle: its name, its description and its instructions. The access that the Bundle grants is not part of the object.

The dashboard should use the Bundle object for the descriptive columns and read access separately. For repositories, Get Bundle Repositories returns the Bundle's write access list and its read-only list.